Aiko maintains an open-source library and is about to leave for the airport with her laptop shut in her bag. She wants Claude Code to keep updating the library's tests, following the project rules in the repo's CLAUDE.md file.

A Claude Code cloud session suits this. It runs in a cloud VM (virtual machine) that begins from a fresh clone of her repository, so Claude can reach everything she has pushed, CLAUDE.md included. The session carries on after she closes the laptop, and she can check on it or steer it from any device. The fresh clone is also the limit: whatever exists only on her laptop stays behind and isn't available to Claude. Aiko should push what the task needs before she starts the session.